**Q: How is each skill laid out in the claude-code-playground repo?**

Every skill in the `skills/` directory of the GitHub repository anthropics/claude-code-playground gets a folder of its own. Two things go inside that folder. The first is the skill itself, meaning a `SKILL.md` file together with any supporting files. The second is a README, which is based on `_template/README.md`. The skills kept there are reusable ones that the Anthropic DevRel team uses itself, and they are shared as-is rather than as an official Anthropic product.